**`computer_20251124` traffic in a preserved-thinking measurement**

`computer_20251124` is a tool that draws a 400 on Claude Fable 5.2 outside Amazon Bedrock. An advisor other than `claude-fable-5-2` or `claude-mythos-5-2` does the same. Converting a captured request cannot avoid either error, so such traffic cannot be replayed on Claude Fable 5.2 to count preserved-thinking breaks, the cases where edited history stops replayed `thinking` blocks from matching. Measure it on the model it currently runs, provided that model performs the preserved-thinking check.